Messaging Claude from a phone so that it would carry out work on your computer used to be possible through a Claude Cowork feature that was offered only as a limited beta. That feature was called Dispatch, and it is now retired. The places to work next are the new version of projects (beta, rolling out gradually) and Cowork in the cloud, although neither one matches Dispatch feature for feature.